**Grouping disabled keys by Workspace**

Seo-yeon builds a monthly report of switched-off API keys, grouped by the Workspace each one belonged to. She had planned a special branch for keys in the organization's default Workspace, assuming that they would come back without an ID.

That branch is unnecessary. The Claude API's beta Disable API Key endpoint (`POST /v1/organizations/api_keys/{api_key_id}/disable`) returns a `BetaAPIKey` object, and its `scope` field shows where the key belongs. A key in a Workspace has this shape:

```json
"scope": {
  "type": "workspace",
  "workspace_id": "wrkspc_01AbCdEfGhJkLmNpQrStUvWx"
}
```

The `workspace_id` is the Workspace's real ID even when it is the organization's default Workspace, so Seo-yeon can group all such keys by that value. The case she does need to handle is the other scope, `{"type": "organization"}`, which marks a key that has no Workspace.